**Q: Okay, Claude Code is installed! How do I actually open it and point it at my project?**

Change into the project's directory in your terminal and run `claude` from there:

```bash
cd /path/to/your/project
claude
```

Swap `/path/to/your/project` for the real path of the project that you want to work on; any project directory will do. On first use, Claude Code prompts you to log in. The Claude Code prompt appears with three details shown above it: the version, the current model, and the working directory. A glance at the working directory confirms that the session started in the project you intended.